Among Claude API endpoints, `/v1/messages` is the one named in threshold compaction's data handling terms, and it is named specifically in combination with `context_management`. Threshold compaction is the beta that summarizes older context automatically at a token threshold, enabled by a `compact_20260112` edit in `context_management.edits`. For such requests the terms are twofold: eligible for zero data retention, with restrictions applying to Covered Models, and not eligible for HIPAA.